Identical documented response blocks come back from each current version of Claude's code execution tool, the sandboxed container in which Claude runs commands and edits files. Going from one current version to another therefore takes a single edit to the request. The three versions are `code_execution_20250825`, `code_execution_20260120` and `code_execution_20260521`. The legacy `code_execution_20250522` is outside this group, because it has a different response type. The edit for a current version is a new value in the tool definition's `type` string:

```diff
- "type": "code_execution_20250825"
+ "type": "code_execution_20260521"
```